**Q: I'm building a story-writing tool on Claude, and I worry that a compacted chat will forget things like ideas the writer already turned down. How should the summary be laid out?**

The Claude Cookbook recipe "Session memory compaction" (Anthropic Python SDK, `claude-sonnet-4-6`) shows a summary, called session memory, from a mystery-writing conversation. It has six headings: User Intent, Completed Work, Errors & Corrections, Active Work, Pending Tasks and Key References.

Rejected ideas go under Errors & Corrections, which recorded three plot ideas the user explicitly rejected as not unique enough. Active Work noted that Chapter 2 was complete and Chapter 3 was next. Pending Tasks listed the remaining chapters and epilogue, and Key References kept critical addresses, the timeline and contract terms.